A bike shop leaves a repair-manual chatbot, the disconnect call fails with `503`, and an hour later the owner changes her mind and connects again. The developer must clean up the old tie without breaking the new one.

In Linked billing (Claude Platform OAuth, a Beta Service), a `503` from `POST /v1/user_profiles/{id}/unlink` means only some connections might have ended. Send a revocation request to `auth.claude.com`, with your app's client authentication, for each `connection_id` stored before the failed call. This works at any time, ends what remains, and spares the newer connection.

Repeating the unlink with backoff works within a day, but would end the shop's new connection too. After a day, a repeat can return `200` with an empty list while leftovers keep OAuth tokens or billing access.

The status check (`GET /v1/user_profiles/{id}`) is simpler: on `503`, retry with backoff.